# Pre-launch checklist: putting Claude's web search answers on screen

A product team shipping a news question feature on the Claude Messages API, with the web search tool added to `tools`, can check its interface against these items.

**1. Sources appear beside unedited answers.** API output that is displayed directly to end users must include citations to the original source. No request setting turns citations on, because they are always enabled for web search in the Messages API.

**2. Edited answers have been discussed with the legal team.** If the product modifies the output before display, for example by reprocessing it or by merging it with the company's own material, citations are displayed as appropriate based on consultation with the company's legal team.

**3. The source component fits the data.** Each entry in a text block's `citations` array has type `web_search_result_location`. It supplies a `url` for the link, a `title` for the label and `cited_text`, an excerpt of up to 150 characters of the cited content.

**4. Display code leaves the stored blocks intact.** The citation's fourth field, `encrypted_index`, is a reference that must be passed back for multi-turn conversations, so it stays in the saved history even though the interface has no use for it.

**5. Token estimates leave out the citation text.** The fields `cited_text`, `title` and `url` on a web search citation add nothing to input or output token usage.

**6. Zero matches are shown as zero matches.** A search can succeed and find nothing. The `web_search_tool_result` block then has an empty `content` list, and the interface should not present that as a failure.